**When an External Storage ID is an ARN**

An identifier shaped like `arn:<partition>:s3:::<bucket_name>` can show up where an `estrg_` prefix was expected in the Claude API's beta External Storage feature. It appears through Claude Platform on AWS for storage with `provider_config.type` equal to `aws`: the bucket's ARN serves as the identifier, with the partition taken from the bucket's region. In other cases the value begins with `estrg_`. Both forms are returned in the `id` field of the `BetaExternalStorage` object.